ToolUniverse, a desktop extension in the Claude Desktop App, supports automation of multi-tool studies. A user can ask Claude for a reusable workflow and for a complete proteomics design, as in this sample prompt:

```
Build a reusable workflow that runs multiple literature searches in parallel, consolidates results, and produces a reproducible report. Return the workflow as a composed tool with clear inputs and outputs. Using ToolUniverse's UniProt, PRIDE, and KEGG pathway tools, design a complete proteomics workflow: from protein identification using mass spectrometry data to functional analysis and pathway mapping.
```